Wanting a fresh clone, a game developer tells Claude Code to delete the whole project folder the session is running in. At her desk she got an approval prompt. The same request in her team's locked-down script was denied, and she suspects a bug.

The difference comes from the permission mode. With the PowerShell tool enabled, `Remove-Item -Recurse` on the working directory or one of its parents is treated like any other command that needs approval:

- Modes that ask, such as Manual (`default`), prompt the user.
- `auto` mode sends the command to the classifier model that reviews actions.
- `dontAsk` mode, suited to locked-down CI and scripts, denies it.
- `bypassPermissions` mode skips this check.

Earlier cases take priority. If the target is a system path, such as the home directory, or ends in a wildcard, Claude Code denies it in every mode.